Human review of raw cases belongs in every audit of a Claude API eval's case set. The recommendation is modest: the eval's owner reads a handful of cases directly, alongside the close read of the twenty-to-fifty-case sample in Tier 2 of the audit. A second pair of human eyes on raw cases catches things that no checklist does.